The tax-season-organizer skill's worked example for tax year 2024, in Anthropic's Small Business plugin, treats Form 1099-NEC as required when a contractor was paid USD 600 or more for services. Its summary states this as "Require 1099-NEC (≥USD 600 for services): 5." The shipping vendor in the sample data, FedEx at USD 320, is marked not required, with the note "Below threshold; goods/shipping — exempt." The resulting list is labeled as not tax advice and is meant for an accountant's review.